**Need exact model IDs: which 4.x Claude models work with the bash tool?**

Six Claude 4-generation models are supported by the bash tool, the client tool through which Claude requests shell commands that your application runs. Four are Opus models: `claude-opus-4-8`, `claude-opus-4-7`, `claude-opus-4-6` and `claude-opus-4-5-20251101`. One is a Sonnet model, `claude-sonnet-4-6`, and one is a Haiku model, `claude-haiku-4-5-20251001`. Note that the Opus 4.5 and Haiku 4.5 IDs end in a date suffix, while the other four don't. Pass one of these as `model` alongside the tool definition `{"type": "bash_20250124", "name": "bash"}`.